A graduate student in economics keeps seeing the same account behind large bets on Polymarket. He wonders how this trader has done in the past, what the trader holds now, and whether several similar accounts might belong to one person.

With the Polywhaler plugin connected, Claude can look up four kinds of wallet information. The first is the trader's record. The second is positions, both open and closed. The third is score history, which shows the wallet's scores over time. The fourth is clusters, meaning groups of wallets that appear to be one trader.

He can give Claude the wallet and ask for each in turn. The word "appear" matters when he writes up the cluster result: Polywhaler presents these wallets as seeming to be one trader. Polywhaler also says that its Trade and Smart Money scores are algorithmic estimates from public trading activity and not findings about any person.